`outputSchema`, the optional JSON Schema for a tool's structured results in the Model Context Protocol (MCP) specification version 2026-07-28, helps clients and LLMs understand and handle that output in four ways. It enables strict schema validation of responses. It provides type information for better integration with programming languages. It guides clients and LLMs to parse and use the returned data properly. It also supports better documentation and developer experience.